**I was planning to have Claude use the Graphify plugin to find every caller of a function and then rename it across the repo. Graphify's tools can make those edits, can't they?**

They can't, according to Graphify's Claude Marketplace listing, which states plainly: "Tools do not edit source files." The plugin can help with the first half of your plan by inspecting callers, finding references and investigating the likely impact of the change, with the caveat that results reflect what the indexed graph covers. The rename itself has to happen some other way. The plugin does write some things outside your code: it can save notes to repository memory, and selecting a workspace can change your account default.